**Our Claude Platform on AWS workspace has an ID beginning `wrkspc_`. Should I strip that prefix when turning it into an ARN?**

Keep it. The resource segment of the ARN is the tagged workspace ID, `wrkspc_...` included, and it is the same value your requests carry in the `anthropic-workspace-id` header. Fill it into this template:

```text
arn:aws:aws-external-anthropic:{region}:{account-id}:workspace/{workspace-id}
```

Here `aws-external-anthropic` is the IAM service prefix and `workspace` is the IAM resource type. The `{region}` segment is always populated, and it matches the region that the workspace is bound to, so use that region rather than leaving the segment empty.